**What does `overageEnabled` mean on a rate-limit message?**

*I've been logging `rate_limit_event` messages from the TypeScript Agent SDK and noticed this field on a warning.*

It reports whether the account has usage credits turned on. You'll find it as an optional boolean in `rate_limit_info` on an `SDKRateLimitEvent` that warns about a plan usage limit, meaning `status` is `"allowed_warning"`. The field requires Claude Code v2.1.295 or later. Since the Agent SDK's patch number tracks the Claude Code version it bundles, that corresponds to SDK v0.3.295 or later.

```typescript
if (
  message.type === "rate_limit_event" &&
  message.rate_limit_info.status === "allowed_warning"
) {
  console.log("Usage credits on:", message.rate_limit_info.overageEnabled);
}
```